The Claude API token counting endpoint, `/v1/messages/count_tokens`, accepts the `billing_policy` field and then ignores it. That field belongs to Linked billing, the beta feature that lets a customer's Claude organization pay for requests that your product makes. Acceptance has one condition: the request must carry the `user-profiles-billing-2026-10-01` beta header. With that header present, there's no need to remove `billing_policy` before counting tokens.